"Can I trade this?" is the question employees at an investment firm put to Claude, yet the answer is decided elsewhere. The decision belongs to the firm's pre-clearance system, which checks holding-period rules and the restricted list. What Claude contributes is relaying the result and keeping a log of the exchange, according to the Anthropic guide "The AI investment firm".